**Test plan for a project tag client in Python**

These four checks exercise code that manages project tags, the tag key and value pairs that Claude Enterprise puts on claude.ai projects. The endpoints are part of the Admin API and in beta (`ce-project-tags-2026-10-09`, sent by the SDK). The key needs `read:project_tags` and `write:project_tags`. Use a spare project, since tags affect reports.

**Check 1: an untagged project reads as empty.**

```python
import anthropic

client = anthropic.Anthropic()
api = client.beta.organization.apps.projects.tags
pid = "claude_proj_01KGp4eZNug9ri4kE35RSppq"

assert api.retrieve(pid).tags == {}
```

The client should treat `{}` as a normal answer meaning "no tags".

**Check 2: write and read agree.**

```python
written = api.update(pid, tags={"cost_code": "CC-4410", "team": "research"})
assert written.tags == api.retrieve(pid).tags
```

Both calls give a `project_tags` object with `claude_project_id` and `tags`, and the update's copy holds every tag on the project after the change. One parser can serve both.

**Check 3: a refused tag blocks the whole request.** Send `team` set to `legal` together with a `cost_code` value that is absent from that key's predefined list. Expect a refusal, then call `retrieve` and confirm that `team` is still `research`. The API applies all of a request's tags or none of them.

**Check 4: the client guards archived tags.** Do this one with a stub. Feed the client a `project_tag_value` whose `archived_at` is a timestamp instead of `null`, and confirm that it warns before removing that tag. With an archived value or an archived tag key, a removed tag can't be set on the project again, so a live test couldn't restore its starting state.